**The Events tag of the Zoom Events API**

The Events tag holds six operations, as listed in the Events reference of the partner-built Zoom plugin in Anthropic's `knowledge-work-plugins` repository. Two work on the collection of events, three work on a single event identified by `eventId`, and one is summarized as "Event actions". Each line shows method, path and operation ID:

```
GET    /zoom_events/events                          getEvents
POST   /zoom_events/events                          createEvent
GET    /zoom_events/events/{eventId}                getEventInfo
PATCH  /zoom_events/events/{eventId}                updateEvent
DELETE /zoom_events/events/{eventId}                deleteEvent
POST   /zoom_events/events/{eventId}/event_actions  EventActions
```